**Odd one: my Java service lists a Claude Tag Bundle and sees credentials it never created. Is that a bug, and can it modify them?**

That's expected. The list covers credentials that people added outside the Claude Tag API too, for example in claude.ai.

Whether your service can change one depends on its read-only flag. The field is `read_only`, which appears as `readOnly` in the Java and PHP SDKs and as `ReadOnly` in C# and Go. When it's `true`, the API can neither update nor delete that credential. A credential of a type that the API can't add is one such case. Check the flag before attempting a change, and delete read-only credentials in claude.ai. The Claude Tag API is a beta available to Claude Enterprise organizations only.